**An escalating incident, step by step, in the Zoom plugin's fallback architecture**

This illustrative sequence applies the fallback matrix from "Distributed Meeting Creation and Event Processing with Fallbacks", a reference in the Zoom plugin (partner-built/zoom-plugin, GitHub repository anthropics/knowledge-work-plugins), to a meeting creation service.

**Stage 1: the API returns errors.** A create call to the Zoom REST API comes back with `429` or `5xx`. The service retries with backoff first, and its fallback is to queue the command for delayed retry.

**Stage 2: errors become an outage.** For a dependency outage, the primary response is to open the circuit breaker, which blocks calls for a cool-down period. The fallback is to serve a degraded status and queue commands. The reference's create command shows this path:

```ts
if (!deps.breaker.canCall()) {
  // degraded mode: queue command for delayed processing
  await deps.queue.publish('meeting.create.delayed', input);
  return { accepted: true, mode: 'degraded_queued' };
}
```

**Stage 3: the token will not refresh.** The service retries the token exchange. Its fallback is to fail fast, alert, and pause new create requests.

**Stage 4: failed messages are replayed.** Messages that landed in the dead letter queue (DLQ) are handled by the example worker `replayDlq`, whose `topic` parameter defaults to `'meeting.create.delayed'`, the same topic used in degraded mode:

```ts
const failed = await dlq.receiveBatch(100);
for (const msg of failed) {
  await dlq.moveBack(topic, { ...msg, replayedAt: Date.now() });
  await dlq.ack(msg);
}
```

One run takes at most 100 messages. Each gains a `replayedAt` timestamp on its way back to the topic, and the acknowledgment follows the move.